The IT director at a litigation firm is deciding where a Claude-based document review tool should run, since some matters are more sensitive than others. Anthropic suggests that lawyers weigh whether a given matter's sensitivity calls for one of two options.

The first is Zero Data Retention (ZDR), which API customers can use on eligible endpoints and models instead of the standard 30-day retention. For Anthropic's most capable models, where safety monitoring requires it, prompts and outputs are retained for 30 days and then automatically deleted.

The second is an in-tenancy deployment, meaning Claude accessed through AWS Bedrock or Google Cloud Vertex AI so that data stays in the firm's own cloud environment. That choice changes where data resides and whom the firm contracts with, but it does not by itself switch off safety monitoring. Whether either configuration meets the firm's obligations is a question for its own counsel.